**One pipeline for every Claude plan?**

*After an acquisition we have Claude Code users on Pro, Max, Team, and Enterprise. The Claude Code Analytics API skips them all. I want to maintain a single thing. Which?*

OpenTelemetry export. The Claude Code Analytics API omits usage from people who sign in with a Claude subscription, and three options track that usage instead:

| Option | Availability |
| --- | --- |
| OpenTelemetry export | Any plan |
| Analytics dashboard in claude.ai | Team and Enterprise plans |
| Claude Enterprise Analytics API | Claude Enterprise organizations only |

Only the first row has no plan requirement. The claude.ai dashboard would miss your Pro and Max users, and the Claude Enterprise Analytics API would miss everyone outside Claude Enterprise. Setup is described at https://code.claude.com/docs/en/monitoring-usage.